Assigning several items to each agent is how a large reviewed job stays within bounds in a Claude Managed Agents (beta) dynamic workflow run. Take 800 files: one agent per file plus a reviewer for each comes to about 1,600 agents, before anything is redone. Giving each agent four files brings that to about 400. The switch from one item to several is called for whenever a job with reviews could exceed the run's limit of 1,000.